**Q: I'm new to the equity-research plugin in anthropics/financial-services. When its initiating-coverage skill assembles a report, where does valuation go, and how is it broken up?**

The skill's Task 5 (Report Assembly) reference puts Valuation Analysis on pages 31-40 of the initiation report and sets 800-1,200 words for Valuation Methodology. Five parts have their own lengths:

- DCF (discounted cash flow) Analysis: 300-400 words
- Comparable Companies: 300-400 words
- Precedent Transactions: 200-300 words, only if applicable
- Valuation Reconciliation: 200-300 words
- Price Target & Recommendation: 300-500 words

Precedent Transactions is the only one of the five that carries a condition.